**Surely the `effort=medium` round wins the example hill-climb? It's newer and costs less than half as much.**

It doesn't, because "best" in that Claude eval hill-climb table follows the test score. The two rounds after the baseline compare like this:

| round | change | test | train | $/run |
|---|---|---|---|---|
| 1 | when-to-search rule | 0.70 | 0.73 | $2.97 |
| 2 | `effort=medium` | 0.68 | 0.71 | $1.40 |

Round 1 scores 0.70 on the test cases and round 2 scores 0.68, so round 1 remains the best even though round 2 is both the latest and the cheapest. The savings aren't discarded: the example's proposed next step combines round 1's rule with `effort=medium` and re-checks latency.